**CIMD and DCR compared**

An OAuth-protected MCP server has to learn who its client is. The auth reference in Anthropic's `build-mcp-server` skill (mcp-server-dev plugin) describes two OAuth 2.0 mechanisms for this: the Client ID Metadata Document (CIMD) and Dynamic Client Registration (DCR).

| | CIMD | DCR |
|---|---|---|
| Origin of `client_id` | It is the HTTPS URL where the host publishes its client metadata. | It is returned after the host POSTs its metadata to the `registration_endpoint` it discovered. |
| Server's job | Fetch the document and validate it. | Run a registration endpoint. |
| Stored client records | None | Yes |
| MCP spec 2025-11-25 | Promoted to SHOULD (preferred) | Demoted to MAY |
| Claude auth type | `oauth_cimd` | `oauth_dcr` |

Both lead into the auth-code flow. Apart from the fetch-or-register step, the server's responsibilities match. A CIMD server publishes RFC 8414 OAuth Authorization Server Metadata at `/.well-known/oauth-authorization-server`, advertising `client_id_metadata_document_supported: true`. It also publishes an MCP protected-resource metadata document pointing at that metadata, fetches and validates the `client_id` URL at authorize time, and checks bearer tokens on requests arriving at `/mcp`. A DCR server replaces the fetch with its record-storing registration endpoint.

Claude's MCP client supports both types, with CIMD recommended over DCR for directory entries. Volume matters: DCR registers a new client every time there is a fresh connection, so high-volume directory entries should prefer CIMD or Anthropic-held credentials. DCR remains as a backward-compatibility fallback for hosts that have not yet moved to CIMD.